Dozens of design projects appeared as shareable items in claude.ai one afternoon. A platform engineer has been grouping them by timestamp to guess which ones came from the same bulk move.

The Compliance API activity feed offers an exact key. `design_systems_migration_started` records that a member started a migration run, which publishes Claude Design projects as claude.ai artifacts. Its `design_systems_migration_id` (for example "dsmg_01HX...") also appears on each `design_project_artifact_published` activity that the migration causes.

```
GET /v1/compliance/activities?activity_types[]=design_systems_migration_started&activity_types[]=design_project_artifact_published
```

She groups the publish activities by `design_systems_migration_id` and matches each group to its start activity. On a publish caused by a run, the `actor` is the member who started the run, who need not be the project's owner. A publish activity omits the field when no migration run published the artifact.